**I believed that omitting thinking meant a Claude stream would contain no thinking events. My test asserting that just failed. Bug?**

The test's assumption is the problem. On the Claude Messages API, the thinking setting `display: "omitted"` removes the text, not the events. Each streamed `thinking` block still emits at least one `thinking_delta` event, and possibly several, and the `thinking` string in every one of them is empty:

```json
{"type": "content_block_delta", "index": 0, "delta": {"type": "thinking_delta", "thinking": ""}}
```

A better assertion is that each `thinking_delta` has an empty `thinking` value. The block also finishes with a `signature_delta`, just as it does under `display: "summarized"`, and its `signature` has to stay with the block.